At a ticketing startup, the shared build machine holds a long-lived key that can reach the live system, left over from an old release script. Amara, the security engineer, hears that the team wants long-running agent jobs on that same machine and asks how they should be contained.

The guidance for Claude Code in CI/CD is to sandbox execution so that long-running agents run safely. It comes down to four properties of each agent job:

- The job runs in a container.
- A network policy applies to that container.
- Its tokens are short-lived and scoped.
- By default it holds no production credentials.

Amara therefore asks for a sandbox profile for agent jobs and keeps the old production key out of it. Claude Code steps such as `claude -p` build triage run under that profile with scoped tokens only.